**How do I cap advisor calls with `max_uses` in Claude Managed Agents? Also, my parser never finds an `advisor_tool_result` block.**

Those two names come from the other place the advisor is offered. On the Messages API it is a server tool, `advisor_20260301`. In Managed Agents (beta) it is the `advisor` member of the agent's `multiagent` block, and that version differs in both configuration and delivery.

For configuration, the member takes `type` and `model` only. It has no `max_uses`, `max_tokens`, or `caching` fields, so there is no `max_uses` to set.

For delivery, advice arrives through thread events rather than `advisor_tool_result` blocks. Change your parser to watch for an `agent.thread_message_received` event on the primary thread (the session's main conversation) whose `from_agent_name` is `anthropic.advisor`.